**Q: A coworker told me about a "Champion Kit" plugin for Claude Code. Is it just the official Claude Code docs packaged as commands?**

No. The Champion Kit plugin (`champion-kit`) builds on the public Claude Code champion kit, but it adds material of its own: the kit's steps of AI adoption and its plays. Those additions aren't part of the Claude Code docs.

The plugin is a set of commands and routines for Claude Code champions. Claude does the prep work on your real repo, and you stay in charge of what gets used. You can run one of its commands directly, such as `/champion-kit:hackathon`, or ask in your own words and let Claude pick the right command.